**Which Claude API models summarize a conversation on request**

Eighteen models on the Claude API's Messages API can return a conversation summary when the application asks for one. By family, they are Claude Fable 5.2, 5.1 and 5; Claude Mythos 5.2, 5.1 and 5, plus Claude Mythos Preview; Claude Opus 5.6, 5.5, 5, 4.8, 4.7 and 4.6; Claude Sonnet 5.6, 5.5, 5 and 4.6; and Claude Haiku 5.5. The feature they support is on-demand compaction, a beta that requires the `compact-2026-09-04` header.